**Does an idle event from a Claude Managed Agents session always mean the agent has finished? I'm tailing events with the Go SDK.**

No. A `BetaManagedAgentsSessionStatusIdleEvent` carries a stop reason, and when `event.StopReason.Type` is `"requires_action"` the session is waiting on you. In that case keep streaming. Leave the loop only for other stop reasons:

```go
case anthropic.BetaManagedAgentsSessionStatusIdleEvent:
    if event.StopReason.Type != "requires_action" {
        break tail
    }
```

Here `tail` labels the `for stream.Next()` loop, so the `break` exits the loop and not merely the `switch`. The idle event isn't where you respond to paused tool calls. Each one is answered at its own event, the one whose `EvaluatedPermission` equals `anthropic.BetaManagedAgentsAgentEvaluatedPermissionAsk`, by sending an allow or deny confirmation.